**Q: So diligence-issue-extraction reads every contract in the data room, start to finish?**

Not where a threshold applies. The second step of this skill, part of the corporate-legal plugin in Anthropic's claude-for-legal repository, applies a materiality filter drawn from the practice CLAUDE.md or the deal's deal-context thresholds. Its wording is "Don't review everything if the threshold says contracts >$X."

Contracts get a specific ordering. Claude is told to sort them by stated value, if that value appears in the filename or metadata, or by how significant the counterparty is. Review then proceeds from the top down and ends when the threshold is reached or the category has been exhausted.